Priya is building a Windows bot that saves meeting audio for a language school. The bot writes a file, but when she plays it back she hears nothing.

The Zoom Meeting SDK Windows reference in the partner-built Zoom plugin (anthropics/knowledge-work-plugins) puts a silent audio file down to wrong audio format parameters. Its fix is to read the real values from the `AudioRawData` object and then play the file with settings that agree with them. `GetSampleRate()` returns the sample rate in Hz, and `GetChannelNum()` returns the number of channels.

```cpp
data->GetSampleRate();
data->GetChannelNum();
```

The reference's example playback command is:

```cmd
ffplay -f s16le -ar 32000 -ac 1 audio.pcm
```

Priya compares what the two calls return with the values in her own command and corrects any mismatch before playing the file again.